An invoice, receipt, estimate, timesheet, résumé or cover letter can be produced from a conversation with Claude, using what the person says in the chat as its content. The document comes out as a PDF made on basicdocs.app for the person to check and download. In the Basic Docs plugin listed on the Claude marketplace, this work belongs to the component called `basicdocs-documents`.